A verdict on a speed change nobody has timed would be a guess, so a question about one gets a more careful answer: whether measuring it probably makes sense for this particular Claude API application. The developer sees what the change might gain alongside what it costs, the code stays untouched, and one priced offer to run a measurement ends the reply. This is how `/claude-api latency-optimize` treats a question like the following, about the paid fast mode option:

```
/claude-api latency-optimize is fast mode worth it for us?
```